Step 1 of the Zoom plugin's Meeting SDK Electron runbook, in Anthropic's knowledge-work-plugins repository, is titled "Confirm Integration Surface." It asks the developer to verify that the app really is a Meeting SDK embed path for Electron, as opposed to an app that only uses a REST `join_url`. The same step notes that wrapper platforms, which it lists as Web, React Native and Electron, require extra runtime and bridge checks.